Procurement lead Sofia wants a list of vendor contracts whose cancellation windows are about to close. She gets one, but a subscription signed two years ago is missing from it.

Her list came from the Commercial Counsel plugin in Anthropic's claude-for-legal repository:

```
/commercial-legal:renewal-tracker
```

This command outputs everything with a cancel-by deadline in the next 90 days, grouped by urgency.

The gap has a simple cause. Renewal tracking only knows about contracts that were reviewed through the plugin or bulk-loaded from a contract lifecycle management (CLM) system. Her older subscription came in by neither route. Contracts signed before the plugin was installed need a one-time scan. Until that happens, Sofia should not read the list as covering agreements that predate the installation.